**Q: I created a newer federation rule that matches my workload perfectly, yet it still gets Claude API tokens for the old service account. Shouldn't the best match win?**

There is no best-match selection in Workload Identity Federation. Anthropic evaluates federation rules by ID, and the client names the rule in the token exchange request. Nothing searches your other rules implicitly, so a workload that keeps sending the old `fdrl_...` ID keeps being checked against the old rule and its target service account.

Change the client to specify the new rule's ID. Anthropic will then verify the workload's JWT against that rule's match criteria. Check them before switching, because the JWT is accepted only when every matcher configured on the rule passes.